Every time her company connected another Slack channel to Google Cloud, Aisha had to edit a list of agent identities by hand, and any agent she missed was refused.

With Claude Tag's federated agent access, the workload identity provider's attribute condition decides which tokens Google accepts. A condition that lists full subjects must include the requesting agent's subject, and Aisha has to check that each one starts with her **Subject prefix** before adding it. To accept every agent in her organization instead, she can test for that prefix:

```
assertion.sub.startsWith("wimse://identity.anthropic.com/org/<your organization ID>/agent/")
```

This alternative accepts the same agents, provided that `attribute.org` is mapped from `assertion.tenant`:

```
attribute.org == "<your organization ID>"
```